**Q: Which skills come with the Honeycomb plugin for Claude? Names, please.**

Six skills appear in the Honeycomb plugin's listing in the Claude plugin marketplace:

- `beeline-migration`, for moving from Honeycomb Beelines to OpenTelemetry
- `create-honeycomb-board`, for designing and creating a Honeycomb board (dashboard)
- `metrics-queries`, for querying OpenTelemetry metrics datasets in Honeycomb
- `observability-fundamentals`, for the first principles of observability
- `otel-genai-instrumentation`, for instrumenting GenAI/LLM applications with OpenTelemetry
- `otel-instrumentation`, for OpenTelemetry SDK setup, custom instrumentation and sending data to Honeycomb

Besides these skills, the listing shows one command (`/honeycomb-setup`), two agents (`honeycomb-investigator` and `instrumentation-advisor`) and two hooks (`PreToolUse` and `PostToolUse`).